**Is it safe to run the schema change twice?**

Yes. Repeating the database schema change that runs before the servers start, known as the migration, is safe in self-hosted Claude Managed Agents. So an upgrade that failed on its first try can be attempted again by starting the new release a second time. That second start should come only after the logs have been read and the cause of the failure has been fixed.